An email, a call script and a LinkedIn message are the three drafts that Claude is asked to produce when composing outreach with the Common Room plugin from the anthropics/knowledge-work-plugins repository. The detailed format rules for each of these channels, along with examples and guidance on tone, are kept in a reference file that the plugin's compose-outreach skill points to. That file is `references/outreach-formats-guide.md`.